Every morning, commercial counsel Adaeze opens five different applications before she knows what her day holds. The daily brief mode of the `/brief` skill, part of the legal plugin in Anthropic's anthropics/knowledge-work-plugins repository, is designed to gather that picture in one place. She runs:

```
/brief daily
```

The result is a morning summary of everything a legal team member needs to know to start the day. The skill has Claude check five kinds of source for legal-relevant items: email, calendar, chat, the CLM (contract lifecycle management system) and the CRM (customer relationship management system). Each one is checked only if it is connected. If Adaeze's CRM is not connected, it is not scanned, and the brief lists it under Sources Not Available.